**Q:** Can I treat `last_revoked_reason.type` as a closed two-value enum in my types?

**A:** Leave room for other values. In Claude Platform OAuth linked billing (beta), when `GET /v1/user_profiles/{id}` reports a profile as `disconnected`, `last_revoked_at` gives the time its last connection ended and `last_revoked_reason.type` gives the cause. These two reasons are examples, not the full set:

- `revoked_by_admin`: someone in the customer's organization holding the Admin or Billing role unlinked your app.
- `revoked_by_app_owner`: the unlink came from your side, either your organization or your back end.

Despite its name, `revoked_by_admin` refers to the customer's staff, and it covers their Billing role as well. Add a fallback branch for unrecognized reasons.